"Which of these people count as our end customers?" asks the architect at a telecom software firm, looking at two revenue lines. The first is a support chatbot inside a mobile app, where subscribers ask about their bills. The second is a gateway through which outside developers buy access to the Claude API.

For Claude API user profiles, both groups count. End customers are the firm's customers who use Claude through its product or platform, so the term covers app users talking to the chatbot as well as developers buying resold access. It doesn't matter whether they see the name Claude. Their requests arrive under the firm's organization, and user profiles let Anthropic tell each one's traffic apart. The firm creates a user profile for each subscriber and each developer, then sends the matching ID with every request made for them.